**A guide to the lead-triage skill's supporting files**

The main instructions for lead-triage, a skill in Anthropic's Small Business plugin that scores and ranks inbound HubSpot leads, are in `small-business/skills/lead-triage/SKILL.md` in the repository anthropics/knowledge-work-plugins. That file points to three reference files.

| File | Contents |
|---|---|
| `reference/hubspot-scoring.md` | HubSpot field names, scoring weights and ICP defaults |
| `reference/gotchas.md` | Edge cases: stale data, zero leads, pipeline disambiguation and customer contamination |
| `reference/examples/happy-path-triage.md` | Worked output for a 7-lead list, with a draft and a slot proposal |

ICP stands for ideal customer profile, the industry and company size against which a lead's fit is scored. Someone asking how a score is weighted would open the first file, someone facing an unusual case the second, and someone wanting to see finished output the third.

Several firm rules sit in the main file itself, under its approval gates. Two of them involve the lifecycle stage, the HubSpot field that labels a contact as, for example, `Lead` or `Customer`.

The first decides who can be listed. Any contact at the `Customer` or `Evangelist` stage stays out of the lead list, and the rule carries no exception.

The second decides what can be edited. Claude is told not to alter a contact's lifecycle stage, and not to mark a lead Unqualified, without an explicit request from the owner. A low score therefore moves a lead down the ranking and leaves its stage and status in HubSpot as they were.